**Our old Claude API key was set up by someone who quit last year, and it still works. Is that a bug?**

If it's a workspace key, that is expected. A workspace key is the legacy type of Developer API key on Claude Platform, created with **Linked account** set to **Not linked**. It acts as no one and stops working when its workspace is archived, so the departure of the people who set it up changes nothing.

That persistence is the reason to replace it: moving off a workspace key gives you better security and observability. Personal keys and service account keys are tied to an identity, so they don't outlive their owners. Depending on where the code runs, Workload Identity Federation or CLI sign-in may be the better replacement.